**C++/CLI, P/Invoke, COM Interop and Reverse P/Invoke: when each applies**

C++/CLI wrappers, P/Invoke, COM Interop and Reverse P/Invoke are interop techniques for connecting native code and .NET code. The Zoom plugin's UI Integration Guide for Zoom Video SDK Windows (Anthropic's knowledge-work-plugins repository) assigns each one to a scenario:

- A C++/CLI wrapper serves a native C++ library used from a C# app, and it is the technique that the guide teaches.
- P/Invoke serves a C library used from a C# app. It is simpler and needs no wrapper.
- COM Interop serves a COM library used from a C# app.
- Reverse P/Invoke or COM serves a .NET library used from a C++ app.